The `source` object of a hillclimb v2 `state.json` supplies provenance for an eval report on Claude Platform, and `report.html` displays it as a grey header bar. The object is optional and has four fields, covering location, file count, content hash and generation time.

```ts
source?: {
  path:         string,  // relative path of the data dir
  n_files:      number,
  content_sha:  string,  // sha256 over sorted (relpath, file-sha) pairs
  generated_at: string,  // ISO 8601
}
```